**Writing Safety Case responses that Anthropic can read**

A response encrypted under a different KMS key is unreadable to Anthropic, so stick to the bucket's default encryption when your team answers a Safety Case. This rule covers Amazon S3 buckets used as customer-owned storage in the Enterprise Frontier Safeguards (EFS) beta. Team members who already have read access need two additions to their IAM policies before they can save a response: `kms:GenerateDataKey` on the key, and `s3:PutObject` on `review-responses/*`.